Employment Legal is a jurisdiction-aware plugin for Claude, listed among the practice-area plugins in Anthropic's Claude for the legal industry guide. According to Anthropic, it does five things: it reviews hires and terminations, classifies workers, tracks leave deadlines, runs investigations, and drafts policies with state supplements. Like other Claude plugins, it is a single installable package aimed at one practice area, in this case employment law.